**Q: What goes in an agent file for a Claude Code plugin? And how do I make the agent fire dependably?**

According to the agent-development skill in Anthropic's plugin-dev toolkit, an agent file consists of YAML frontmatter plus a system prompt. The skill lists five frontmatter fields: `name`, `description`, `model`, `color` and `tools`. For your second question, look at the `description` field. The skill teaches a description format that uses `<example>` blocks for reliable triggering. Its reference docs include one named triggering-examples, and its complete-agent-examples resource contains 4 full agents that you can study.